Every time someone on Tomás's e-commerce team changes a database table, starts a feature or patches a familiar security hole, they retype long instructions to their AI coding tool, each in a slightly different way. Tomás, one of the company's pilot users, wants a shortcut that follows house standards.

Anthropic's guide "Scaling agentic coding across your organization" recommends that pilot users create custom slash commands in Claude Code, tailored to the organization's codebase and standards. These are commands whose names begin with a slash. The guide suggests three examples:

```
/migrate-db
/add-feature
/fix-security
```

In the guide's examples, `/migrate-db` handles database schema updates, `/add-feature` comes with company-specific boilerplate, and `/fix-security` covers common vulnerability patches. They are examples of commands the pilot users would create themselves, and they match Tomás's three chores.